"Transforming the world's largest sovereign wealth fund with Agentic AI: NBIM's journey with Anthropic and AWS" is an on-demand webinar offered by Anthropic. In it, Norges Bank Investment Management (NBIM) gives its firsthand experience of deploying AI and of measuring the impact, and Anthropic and AWS add technical insights. The featured speakers are Stian Kirkeberg and Regina Jarstein of NBIM, Ruben Falk of AWS, and Jonathan Pelosi and Tanveer Mittal of Anthropic.